To keep a Claude Managed Agents (beta) agent on US inference from Python, state the geography at creation, inside the dictionary that names the model. The create response includes the value that was set, so it can be checked afterward. In this example the pin goes in as `"inference_geo": "us"` through `client.beta.agents.create` and comes back on `agent.model.inference_geo`.

```python
agent = client.beta.agents.create(
    name="Geo-pinned assistant",
    model={"id": "claude-opus-5-6", "inference_geo": "us"},
    system="You are a helpful assistant.",
)
print(agent.model.inference_geo)
```